Eleven skills cover the paid advertising work in one Claude marketplace plugin. Money questions fall to budget pacing and waste across channels. Meta audit and creative fatigue deal with Meta advertising. The remaining skills are campaign check, tracking health, search terms cleanup, what needs attention, results recap, competitor ads and a start-here guide. The plugin that bundles all eleven is PaidSync.